A workspace-scoped Developer API key, meaning a key scoped to one workspace, works only in that workspace. Claude API requests made with it don't have to include `anthropic-workspace-id`, the header that names the workspace to use. Sending the header is still allowed, on one condition: its value has to be the ID of the key's own workspace. The header can't point such a key at a different workspace.